**Session budgets and task budgets on Claude Platform**

Session budgets put a hard spending limit on a single session. The limit is in US dollars and is measured at public list prices. In Claude Managed Agents the amount is written in cents, which means "500" stands for $5. Task budgets are a separate feature counted in tokens: they tell Claude how many tokens it has for a full agentic loop, so that it can plan its work and finish before the budget runs out.